**Q: I'm pretty new to the Claude Compliance API, and I've been assuming that when I pull a remote session's messages I get absolutely everything that happened, including the assistant's thinking and any pictures. Have I got that right?**

A: No, two kinds of content are left out. The transcript returned by the "Retrieve remote session messages" endpoint, `GET /v1/compliance/apps/sessions/remote/{claude_remote_session_id}/messages`, does not include thinking blocks, and it does not include images. What you do receive is the user's prompts, the assistant's responses, and the tool calls together with their results. Separately, some notes that Claude's apps add to a user's message for the assistant, without showing them to the user, are withheld, and those `text` blocks come back empty.